**Finding out how many tokens a browser toolset request takes**

Two moments matter when sizing a Claude API request that includes the browser use tool (`browser_toolset_20260801`): before sending it and after the reply arrives. For a forecast ahead of time, a developer calls the token counting endpoint, which yields an estimate. For the precise input token figure, the developer reads the response itself, where `usage` holds the exact count for that request.